A data engineer runs one scheduled job that serves both the marketing team's workspace and the research team's workspace on Claude Platform. He signs in once through his company's identity provider and expects that single credential to cover both.

It covers only one. In the Claude API's beta organization endpoints, a federation rule (`BetaFederationRule`) binds an external OIDC identity to Anthropic and mints an OAuth access token. That token is scoped to a single workspace where the rule is enabled. When a rule is enabled for more than one workspace, the caller chooses the workspace at exchange time.

His job therefore performs one exchange choosing the marketing workspace and another choosing the research workspace. If the rule is enabled through `workspace_ids` or `applies_to_all_workspaces`, its target service account must be a member of the chosen workspace; membership of the default workspace is implicit.